An operations technician maintains an SFTP drop that colleagues have Claude Desktop reach in chats and tasks. She wants to know whether it will keep working when Claude's commands stop connecting to servers with only older encryption.

In Claude for Government and Claude Desktop on third-party (3P), the check for an SSH or SFTP server runs from the users' network with the server's own name and port:

```bash
ssh -o "KexAlgorithms=-diffie-hellman-*,mlkem*,sntrup*" -o "HostKeyAlgorithms=-ssh-dss*,ssh-rsa*" -p 22 git.example.com
```

A prompt to trust the server or enter a password, a successful sign-in, or `Permission denied` followed by sign-in methods such as `(publickey)` means the server needs no change for chats and tasks. If she does change the server, she reruns the command after each change. Hosts for SSH remote sessions have a separate notice with different requirements and dates.